The "design for breach" posture, as Anthropic's Zero Trust for AI agents guide describes it, means assuming that at some point every agent's blast radius will be tested. Blast radius is the guide's measure of the potential damage if something goes wrong. The guide also says that security investment should match this exposure.